Every quarter, an IT developer at a hotel group on Claude Enterprise hand-copies the linked organizations, roles, groups and current settings into a spreadsheet. He wants a script to produce that inventory.

The Compliance API exposes this information under the scope `read:compliance_org_data`. It covers four endpoint families: organizations, roles, groups, and effective organization settings. The scope is carried by a Compliance Access Key, which the primary owner or an organization owner creates in claude.ai. Calling these endpoints with a Console Admin API key returns a 403 naming the required scope.

One boundary affects his spreadsheet. Groups fall under `read:compliance_org_data`, but group members and users fall under `read:compliance_user_data`. If the inventory should also show who belongs to each group, the script needs that second scope too.